A restoration of access was the Claude Platform change reported for July 1, 2026. It covered two models at once, and Anthropic linked a statement, https://www.anthropic.com/news/redeploying-fable-5, for further information. The models whose access came back that day were Claude Mythos 5 (`claude-mythos-5`) and Claude Fable 5 (`claude-fable-5`).